**Detecting a truncated slide deck narration**

A narration that Claude was asked to wrap in `<narration>` tags can come back without a complete block, and the regular expression that extracts it then matches nothing. The Claude Cookbook's Python code treats this as an error and includes the reason the response ended in the error message. When the output was cut off, the fix is a larger `max_tokens`. The field to read on the Claude API message (`narration_response`, whose text is `completion`) is `stop_reason`, and truncation shows up as `'max_tokens'`.

```python
import re

match = re.search(r"<narration>(.*?)</narration>", completion.strip(), re.DOTALL)
if not match:
    raise ValueError(f"stop_reason={narration_response.stop_reason!r}")
narration = match.group(1)
```